"Meeting not initialized" (Error 2) is an error that the Zoom Meeting SDK for Web throws when an app tries to join a meeting. According to the troubleshooting guide in the Zoom plugin from Anthropic's knowledge-work-plugins repository, it means that `ZoomMtg.join()` was called before `ZoomMtg.init()` had completed. The fix is to move the join call into the `success` callback passed to `init()`:

```javascript
ZoomMtg.init({
  leaveUrl: '...',
  success: () => {
    ZoomMtg.join({ ... }); // Wait for success callback
  }
});
```